**OAuth error responses for failed grant checks**

Standard OAuth errors are how an authorization server turns down a workload authorization grant. Such a grant is the short-lived JWT that Anthropic sends to your token endpoint so that an agent in Claude Managed Agents can get an access token under its own identity (beta, available by request). A token is issued only when all checks pass, including issuer, signature, type, audience, time, scope and replay. If any check fails, the server responds with a standard OAuth error, for example `invalid_grant` or `invalid_scope`.